**Could Anthropic's ingest, read or maintenance role call KMS directly with our EFS bucket key?**

No. Those three roles can use the key only by way of S3. In the Enterprise Frontier Safeguards (EFS) CloudFormation template, each of their KMS grants on the bucket's key (`RetentionKey`) has a `kms:ViaService` condition. The read role's statement shows it:

```yaml
- Sid: DecryptThroughS3
  Effect: Allow
  Action: ["kms:Decrypt"]
  Resource: {"Fn::GetAtt": [RetentionKey, Arn]}
  Condition:
    StringEquals:
      kms:ViaService: {"Fn::Sub": "s3.${AWS::Region}.${AWS::URLSuffix}"}
```

An identical condition sits on the ingest role's `EncryptThroughS3` statement and the maintenance role's `EncryptAndDecryptThroughS3` statement, both of which allow `kms:GenerateDataKey` and `kms:Decrypt`. The value `s3.${AWS::Region}.${AWS::URLSuffix}` identifies S3 in the stack's region.